**Q: My notes are a mess. I assume I should sort them into an outline before giving them to Claude in the doc-coauthoring workflow?**

You don't need to. After its initial questions, Anthropic's doc-coauthoring skill (in the anthropics/skills repository) has Claude encourage an "info dump" and advise you not to worry about organizing it. The information it asks for includes background on the project or problem, related team discussions or shared documents, why alternative solutions aren't being used, organizational context (team dynamics, past incidents, politics), timeline pressures or constraints, technical architecture or dependencies, and stakeholder concerns. There are several ways to supply it: write stream-of-consciousness, point to team channels or threads to read, or link shared documents.